HIPAA eligibility on Claude Platform includes turning off thinking, the Messages API feature used through `/v1/messages` with `thinking`. It doesn't extend to thinking titles, which aren't HIPAA eligible. The platform enforces that exception at request time: when a HIPAA-enabled organization sends the `thinking-display-titles-2026-12-01` beta header, the request returns a 400 error.